Up to 90% lower cost and up to 85% lower latency on long prompts were the figures Anthropic gave on March 13, 2025 for reusing context across API calls. The saving comes from not resending the same material with every request: a developer stores context that is accessed often, for instance a large document, a set of instructions or a group of examples, and Claude keeps knowledge of it from one call to the next. On the Anthropic API this mechanism is called prompt caching.